`claude_artifact_external_sharing_permission_updated` is a Claude Compliance API activity type, returned by GET `/v1/compliance/activities`, for a permission on a single artifact. It is recorded when an organization admin allows one artifact to be shared outside the organization by link while the organization-wide external sharing setting is off. The same type is recorded when an admin revokes that permission.